Month-end closer is one of the pre-built finance agent reference architectures that Anthropic has shipped, a set of ten templates that each package the skills, tools, and data connections a workflow needs. Listed under finance and operations, it runs the close checklist, prepares journal entries, and produces close reports. Firms using Claude can customize the template to their data sources and review steps.